A technical writer preparing an internal newsletter wants to show colleagues what hands-on collaborative efforts exist around the Model Context Protocol (MCP). Her draft lumps security chats together with teams that build things, and a reviewer says they are different kinds of group.

The reviewer is right. Teams that push specific solutions by producing deliverables are MCP Working Groups. SEP-1302, the MCP proposal created on 2025-08-05 that formalized them, lists four examples:

- Registry
- Inspector
- Tool Filtering
- Server Identity

Security in MCP and Auth in MCP appear in the same proposal as examples of Interest Groups, which collect problems through discussion. The writer can move those to a separate list. Because SEP-1302 is a Final proposal preserved as a historical record, she should present the four names as examples given in that proposal.